`anthropic-java` stays in the build even when a cloud platform artifact is added. The platform artifact, such as `anthropic-java-bedrock`, is a second dependency for the Anthropic Java SDK that sits beside the base library and does not substitute for it. The two must carry the same version, so a Gradle project on `3.24.0` lists that number twice.

```groovy
implementation("com.anthropic:anthropic-java:3.24.0")
implementation("com.anthropic:anthropic-java-bedrock:3.24.0")
```